**Which models can advise Claude Fable 5.2**

Only two choices of advisor model are permitted when Claude Fable 5.2 is paired with one. Fable 5.2 itself can fill the role, and so can Claude Mythos 5.2, the same model offered to organizations in Anthropic's Cyber and Life Sciences Verification Programs. This rule from Anthropic applies to anyone using the advisor tool with Fable 5.2.